A code-review bot runs on Claude Platform on AWS under a Zero Data Retention (ZDR) arrangement that the company already holds. A developer plans to switch the bot to Claude Opus 5.6 and assumes the arrangement carries over automatically to any model.

That assumption can be wrong, because a ZDR arrangement might not apply to every model. Claude Opus 5.6 is one of the Covered Models, a group that requires 30-day data retention unless the organization qualifies to use them under ZDR.

Before changing the model, the developer should ask the company's Anthropic account representative whether the organization qualifies. If it does, Claude Opus 5.6 can be used under ZDR. If it does not, the team can keep the workloads that depend on ZDR on a model without the 30-day requirement.